**The same download error, every single time**

Help desk technician Priya has had a warehouse planner retry five times, and Claude Desktop on third-party (3P) keeps showing **Couldn't download Claude's workspace**. She suspects a faulty laptop.

The network path is the better suspect. The app fetches two components from `downloads.claude.ai`: the virtual machine workspace bundle and the Claude CLI binary, the agent helper that runs sessions. When the same message for either one returns on every attempt, the usual cause is a proxy, secure web gateway, or web filter between the device and that host. Such equipment can block the app's requests, cut off the transfer partway, or return its own page in place of the file. The workspace bundle is more than 1 GB.

Less often, security software on the device locks or quarantines the downloaded files. Priya should therefore look at the network equipment first and the device's security software second.